**Updating an organization's IP allowlist without losing ranges**

Every IP range that an organization wants to keep has to be in the request when it updates its IP allowlist through the Claude API beta, since omitted ranges are removed. The new list takes the place of the old one in a single atomic write. Enforcement is left alone, being neither switched on nor switched off by the update. This operation is Replace IP Allowlist:

```
POST /v1/organizations/ip_allowlist
```